Noor writes data pipelines and would rather ask Claude which add-ons suit her work than browse catalogs by hand. On her company's setup, which runs Claude Code through a third-party provider, Claude has no way to look.

Claude Code has four built-in tools for this kind of discovery. `SearchPlugins` searches your claude.ai plugin catalog, and `SearchSkills` searches claude.ai skills. `SuggestPluginInstall` shows a card of suggested plugins you can add, while `SuggestSkills` shows a card of claude.ai skills you can add. All four are available in the same sessions as `ListPlugins`, the tool that lists the plugins enabled for your claude.ai account. They require a cloud session or the desktop app, and they are not available on third-party providers. Noor needs a cloud or desktop app session that does not run on such a provider.